**`daily-production-report` run alone does not publish**

When `daily-production-report`, a Claude for Manufacturing skill, is run alone, it never creates or updates the Operations Command Center dashboard and never writes a day record. Only the `morning-plant-pulse` skill does those things. A standalone run returns its page in the conversation, ends with the placement line *"save it over yesterday's,"* and never says the dashboard was updated. The skill's stated reason: "Two dashboards showing the same numbers is how a meeting ends up arguing about which is right."